Datadog's log query syntax is illustrated in the datadog-api skill (Anthropic's claude-tag-plugins repository) with this example:

```
service:web status:error @http.status_code:>=500 "exact phrase" -excluded
```

An `@` prefix marks a log attribute, so `@http.status_code` refers to an attribute. A name without a prefix is a reserved field, and the reserved fields listed are service, status, host and source.